Two inputs are what it takes to kick off a reconciliation run: the trade date and the asset-class list, both sent in a steering event. When one particular break between general ledger and subledger needs another look, a later event in the session can have it re-traced on its own. The file `steering-examples.json` holds examples of these events for the GL Reconciler managed-agent template in Anthropic's GitHub repository anthropics/financial-services.